**Q: What state should an MCP client keep so that scope upgrades don't repeat forever?**

Keep a retry limit and a record of upgrade attempts. Under the Model Context Protocol (MCP) authorization specification, version 2026-07-28, for HTTP-based transports, clients SHOULD implement retry limits and SHOULD track scope upgrade attempts. A scope upgrade is a run of step-up authorization, where the client asks for a new access token with an increased set of scopes after an error such as `insufficient_scope`.

The purpose is to avoid repeated failures for the same resource and operation combination, so that pairing is the natural thing to track. For example, if a write operation on one resource keeps failing after re-authorization with `files:write`, the record tells the client that it has already tried this upgrade.